Midway through preparing a client renewal, an account executive asked Claude to gather recent discussions from chat, email and shared documents. An answer arrived, along with a notice that one tool had failed. She wondered whether the whole search had broken.

It had not. In enterprise search, the "Ask Your Org" project on Claude Team and Enterprise plans, a failed connector (the link between Claude and a service such as Gmail or Slack) does not stop the search. The project goes on searching the remaining connected tools and displays a notice about the one that failed. Her answer therefore drew on the tools still working. To restore the missing one, she should try reconnecting it through Settings > Connectors. If the problem persists after that, the next step is to contact an Owner of her organization.